**I log `e.stderr` whenever my Python agent throws ProcessError, but it always says "Check stderr output for details". Isn't that attribute supposed to hold the real stderr?**

It doesn't. In the Python Claude Agent SDK, this line of the `ProcessError` message is fixed text:

```
Error output: Check stderr output for details
```

It is not what your Claude Code process printed, and the exception's `stderr` attribute is filled with that same fixed text. Logging the attribute therefore tells you nothing about the failure.

To see what the Claude Code CLI really wrote to stderr, pass a `stderr` callback in `ClaudeAgentOptions` and log whatever the callback receives. The exception's `exit_code` attribute does carry the real exit code.